Thirty days is the point down to which custom retention windows can be configured for Claude.ai and Claude Cowork, according to the Zero Data Retention answer in Anthropic's CIO FAQ for legal teams. That FAQ belongs to the Claude for legal adoption roadmap. The retention setting covers both Claude.ai conversations and Cowork sessions, and it is part of the custom data retention that comes with Enterprise plans.